A nightly script at a bookshop has Claude Code turn supplier notes into JSON of a strict shape. Occasionally the run fails because the output never matched, so Ravi, who maintains it, wrapped the whole command in a shell loop.

Claude Code already retries. In non-interactive mode with the `-p` flag, when the model's response fails validation against the schema passed with `--json-schema`, `MAX_STRUCTURED_OUTPUT_RETRIES` sets how many attempts are allowed. After that many failed attempts with no valid output, the run fails. The number counts attempts in total: the default of 5 means a first attempt plus four retries.

```bash
export MAX_STRUCTURED_OUTPUT_RETRIES=8
```

Ravi puts this line before the `claude` command. The same cap applies when a workflow subagent's structured output fails validation, so his new value covers those cases too.